A data analyst on the Claude Pro plan has a key for a market-data MCP (Model Context Protocol) server. The provider wants it sent in a particular header and also asks for a second header. A colleague's instructions mention a **Request headers** area, but her dialog shows a **Sign-in method** menu.

Claude's **Add custom connector** dialog has several forms, and the way it asks for a sign-in shows where headers go. In the form with a **Sign-in method** menu, she:

1. Chooses **API key** and enters the key.
2. Picks the header Claude sends it in under **Send as**.
3. Clicks **Add extra header** under **Other options** for the second header.

Claude stores header values securely, doesn't show them again after saving, and sends them on every request to the server. Everyone who uses the connector shares the API key she enters.